Customer billing approval already works in a choir-rehearsal planning app, and the next ticket is a sign-in flow. The developer intends to duplicate the existing request code, keep every parameter as it is, and change the button text.

Claude Platform OAuth, currently in beta, covers sign-in requests in a reference of their own, titled "Sign-in scopes, tokens, and claims". It is used together with the general OAuth endpoints and parameters, such as the endpoint URLs on `auth.claude.com`, client authentication and the authorization request parameters. Wherever the two differ, the sign-in rules take precedence. Before reusing any value from the billing flow, such as `scope=billing:attribution`, he compares it with the sign-in reference and follows that reference on every point of disagreement.